For one Claude Code session without the Artifact tool, which publishes output as a private page on claude.ai, set `CLAUDE_CODE_DISABLE_ARTIFACT` to `1`. To record the choice in your user settings instead, run `/config` and switch off the row labeled **Artifacts**. Claude Code then saves `enableArtifact` in that file and, in the same step, clears `disableArtifact`, the deprecated key that `enableArtifact` replaced.